After a weekend move to new hardware, a veterinary chain's appointment lookup tool stops answering Claude. The engineer on call can reach the tool from her laptop and assumes the network is fine.

The chain reaches this Model Context Protocol (MCP) server through an MCP tunnel in Claude Enterprise. There, a proxy passes each request to a route, which names the server's internal host and port. The proxy's log shows `upstream connection failed`. That message and `DNS lookup failed` call for the same checks, made from the proxy's own pod or container:

1. Confirm the host and port in the route.
2. Confirm that DNS resolves the host.
3. Look for a firewall or network policy in the way.

Her laptop test was run from the wrong place. For a research preview tunnel, these steps apply only on release 3.0.0 or later.